**I'm nervous about retrying a failed served-version change on a Claude Enterprise plugin. Could a second attempt make things worse?**

The Plugins API request is safe to repeat, so retry any `5xx` with backoff, up to a limit you set. A `503` is usually temporary, for example when a content scan result is unavailable. If it persists, choose another version or contact support.

The served version might have changed despite the error. Before giving up, fetch the plugin with `GET /v1/organizations/plugins/{plugin_id}` (scope `read:plugins`), which returns one plugin, and read `served_version_id`. In Python:

```python
client = anthropic.Anthropic()

plugin = client.organization.plugins.retrieve("plugin_01Hq3vX8kZcN2mB7pR4tY9wL")

print(f"served_version_id: {plugin.served_version_id}")
```